**Q: Does Claude Code ever clean up background shell commands on its own? How do I stop it?**

It can, starting with Claude Code 2.1.193. That release added automatic memory-pressure reaping for idle background shell commands, meaning that shell commands sitting idle in the background can be shut down when memory is under pressure. The behavior is automatic, so you don't enable it; you opt out of it.

To disable the reaping, set this environment variable:

```bash
CLAUDE_CODE_DISABLE_BG_SHELL_PRESSURE_REAP=1
```

The feature is described as applying to background shell commands that are idle.